**Q: Our help desk gets screenshots from Claude for Outlook users, not logs. Can I tell the HTTP status from the wording?**

Often, yes. On Foundry direct or an LLM gateway using `gateway_api_format: anthropic`, when the gateway or Microsoft Foundry resource refuses the model ID that Claude for Outlook sent, the chat pane error follows the status:

- **400:** starts with "Something went wrong with your request."
- **403:** starts with "Access denied." On a gateway, the gateway's own message can follow.
- **404:** names the model and says that it "isn't available in your organization's Claude setup. Ask your administrator to enable it."

A 401 shows "(HTTP 401)" in its text. Other statuses, and some gateway messages, show other errors. To confirm, have the user select Copy error details and read the `status` line.